Extended thinking is already switched on in a chess-coaching app built on Claude Haiku 4.5 and the Messages API. Yet no reasoning appears between one engine-evaluation call and the next, so a surprising evaluation is never thought through before the following move is tested.

What is missing is interleaved thinking, the reasoning that happens between tool calls. On Claude Haiku 4.5 and Claude Opus 4.5 it is in beta, and the Messages API requires this beta header:

```text
interleaved-thinking-2025-05-14
```

The developer sends the header and leaves extended thinking on. Neither piece is enough alone, because these two models interleave only when extended thinking and the beta are used together. Extended thinking is deprecated. On Claude Haiku 5.5, interleaved thinking is part of adaptive thinking, is on by default on the Messages API and needs no such header.